At a small game studio, a Python bug-triage agent reads crash reports through tools all day. The lead wants a nightly figure showing how much smaller a saved conversation gets when stale tool output is dropped.

Tool result clearing (`clear_tool_uses_20250919`) is the strategy that drops such output. It is part of context editing, a beta feature of the Claude API. The Python SDK's `client.beta.messages.count_tokens` accepts the same edits and reports the count before and after, so the saving is one subtraction:

```python
response = client.beta.messages.count_tokens(
    model="claude-opus-5-6",
    messages=saved_conversation,
    betas=["context-management-2025-06-27"],
    context_management={
        "edits": [
            {
                "type": "clear_tool_uses_20250919",
                "trigger": {"type": "input_tokens", "value": 30000},
                "keep": {"type": "tool_uses", "value": 5},
            }
        ]
    },
)
saved = response.context_management.original_input_tokens - response.input_tokens
```

Here `original_input_tokens` is the count before any clearing, and `input_tokens` is what remains after edits that start above 30,000 input tokens and keep five tool uses.